A woman who coordinates volunteers for a community choir was booking a tour that crossed a land border. She had heard that Claude could be extended with a tool for travel waits, and before suggesting it to the committee she wanted to know who had built it and where it was listed.

The tool she had in mind is Borders, a plugin listed in the Claude marketplace on claude.com. Its page is at https://claude.com/marketplace/plugins/borders. The listing names the maker as system operator, and it carries the label "Anthropic verified". Those two details answer her questions directly: the plugin comes from system operator, and the marketplace marks it as "Anthropic verified". She could point the committee to that page and name both the maker and the label when she proposed it.